Among the uses named in the Amass Connector's Claude marketplace listing are several research and discovery workflows. They include scientific literature reviews, drug and target discovery, clinical trial landscape analysis, and gene, target and biomarker exploration. The connector, made by Amass, gives Claude access to cross-linked publications, trials, drugs, genes, regulatory approvals and patents for such work.